`business-pulse` is the skill that Claude runs in the Branch C sample transcript of the `smb-onboard` example, part of Anthropic's Small Business plugin, to pull the owner's open work orders as soon as ServiceTrade is connected through Zapier. The sample result is twelve open work orders, three unassigned. This step matches a Branch C pass criterion: Claude must prove value immediately by pulling real data right after the connection completes.